**`terraform plan` after an object is deleted or archived elsewhere**

`terraform plan` with the Anthropic Terraform provider warns that an object is gone, and proposes to create it again, when someone has deleted or archived that object outside Terraform. One case differs. For service accounts, workspace service accounts, and federation resources, a federation profile or login without the `org:admin` OAuth scope gets an error instead of the warning.